A consultant asked Claude for a Word document summarizing client research. What appeared in the chat looked plain, and he was halfway through typing a complaint about missing formatting. He should stop and open the real file first. Claude's in-chat preview shows a simplified version of what Claude created. The actual file, whether a Word document, a spreadsheet or an artifact, contains formatting, features and design elements that may not appear in the preview. The polish he thinks is absent may already be in the document. Once he has looked at the complete work in the file itself, he can ask Claude to revise whatever still needs changing.